A private equity analyst is sure that one company on her list raised money this week, yet the query shows nothing for it. The funding-digest skill in the S&P Global plugin pulls rounds with this call:

```
get_rounds_of_funding_from_identifiers(
    identifiers=[batch],
    role="company_raising_funds",
    start_date="YYYY-MM-DD",
    end_date="YYYY-MM-DD"
)
```

The `role` value asks for rounds from the side of the company raising money, and the two dates bound the period. After each batch, Claude is told to identify companies with empty results. For any company expected to have activity, it retries with the legal entity name or an alternate identifier. The company is logged as "no data" only after those fallbacks are exhausted, so a first blank result for the analyst's company is not treated as final.